**Q: Do I need different retry logic for a Slack-caused `429` versus a Claude Tag API `429`?**

No, one code path covers both. The Claude Tag API, a beta limited to Claude Enterprise organizations, returns `429 Too Many Requests` when your organization exceeds its read budget (`GET` requests) or its change budget (`POST` and `DELETE` requests). A request that sets up a channel has one more possible cause, which is Slack's own rate limits.

The response to any of these is the same: read the `retry-after` header, wait for that number of seconds, and then send the request again. You don't have to work out which limit you hit before retrying.